**Worked example: an admin's view and a Claude Code user's view**

On July 1, 2026, Anthropic announced model entitlements in the Claude changelog. The feature, released in beta, lets admins on Claude Enterprise plans control model access for their team. The same entry said that admins can also set a default, meaning the model that new conversations start with. Two views show how these settings appear in practice.

**The admin's view.** The changelog entry was illustrated with a role's model access table. In that picture, Opus 4.8 was capped at Medium effort, and Sonnet 5's effort menu was open on High. Medium and High are effort levels, which entitlements control alongside the models themselves. The table was an example for one role, and it showed effort being handled model by model.

**The user's view.** Suppose a developer on the Enterprise plan uses Claude Code and has not picked a model. The admin has set a default. When the developer looks at /model, the admin's choice shows up under one of two labels:

- Org default
- Role default

Anthropic describes these labels as appearing for anyone who hasn't picked a model themselves, which is the condition this developer meets.